**Q: I'm fairly new to config hardening, but wouldn't it be friendlier for a program to quietly auto-correct a contradictory config? I assumed that's what Claude Security's config audit would recommend.**

It recommends the opposite. The Configuration Interaction Audit in the Claude Security plugin for Claude Code, which examines dangerous combinations of runtime options, tells Claude to prefer rejection over silent correction. The stated reason is that "a silently corrected configuration is itself a surprise to the operator." An operator who set particular values would end up running something different without knowing it. The top-ranked fix in the audit is therefore to refuse the inconsistent combination at configuration load and give a clear error.